Community Skill Recommender, Community Skill Updater and Registry Sync belong to the `legal-builder-hub` plugin in Anthropic's Claude for Legal repository. The Recommender suggests community skills based on recent activity in other plugins. The Updater checks for updates to community skills that are installed. Registry Sync is a scheduled agent that periodically checks watched registries for new and updated skills. The first two run as slash commands:

```
/legal-builder-hub:related-skills-surfacer
/legal-builder-hub:auto-updater
```